**Q: Which Zoho Books calls does invoice-chase use for overdue invoices?**

The invoice-chase skill in Anthropic's Small Business plugin uses two. The first is `list_invoices` with `status=overdue`, sorted by `due_date`. Each row carries `due_days`, `balance`, `customer_name`, `email`, `reminders_sent`, `last_reminder_sent_date` and the hosted `invoice_url`, which goes into the reminder. The second is `list_contacts` with `filter_by=Invoice.OverDue`, which gives the total per customer. Zoho Books has no send-reminder tool, so the reminders route to the mail connector or come back as copy, the same handling that the skill gives MYOB.